**Prefill continuation: cost of the prompt**

Prefill continuation, which resumes a cut-off response by sending it back as the final assistant message, charges twice for the prompt's input tokens. The Claude Cookbook notebook of May 8, 2024 calls this being "double-charged". The original user prompt appears in the first Claude API request and again in the second, so it is read and billed both times. The technique is available only on the legacy Claude Haiku 4.5 (`claude-haiku-4-5`), as current models return a 400 for a request that ends with an assistant message.